Three hours into an outage, a product director asks the live incident channel in Slack what the situation is right now. The `incident-sitrep` skill of the claude-tag-oncall plugin answers this, on ask or on a schedule, with a sitrep (situation report). Claude finds the previous sitrep, reads the channel and the findings since then, and re-reads the key signal. It posts a numbered, one-screen report containing a status line, a two-sentence TL;DR, impact with peak and now, what happened since the last sitrep, work in progress with owners, needs, the next update, one chart, and links. Its facts come only from people in the channel or from Claude's own fresh read. The director will not find Claude's own guess at the cause or the recovery time in it.